**The `truncated` and `full` markers in openshell-policy denial files**

`truncated` and `full` are two markers in the denial files that the openshell-policy reference (anthropics/claude-quickstarts) keeps under `state/denied`. A line longer than 2,000 characters is marked `truncated`, and it keeps its head and its tail, because the OpenShell supervisor's reason comes last. A session's file stops growing at 5 MB, and its last record is marked `full`. The file cap exists because an agent can produce denials at no cost and the ledger shares the same disk.